**Q: We wrote our own policy mod for Claude Code. How do I make it the only installed mod that runs on developers' machines?**

A mod is a plugin that runs code inside Claude Code. Deploy this complete `managed-settings.json`:

```json
{
  "extraKnownMarketplaces": {
    "acme-tools": {
      "source": { "source": "directory", "path": "/opt/acme/claude-plugins" }
    }
  },
  "enabledPlugins": { "acme-guard@acme-tools": true },
  "prependPlugins": ["acme-guard@acme-tools", "sec-default@builtin"],
  "pluginConfigs": {
    "cc-plugin-sec-default@builtin": {
      "options": { "allowManagedModsOnly": true }
    }
  },
  "disableSideloadFlags": true
}
```

The first three keys install `acme-guard` so that it counts as your organization's, and run it first with the built-in guard, a policy mod that ships with Claude Code, after it. `allowManagedModsOnly` makes Claude Code refuse users' own mods, so none of their hooks run. `disableSideloadFlags` rejects flags such as `--plugin-dir` at startup. Users' settings hooks, status lines and `/goal` keep working, and so do mods built into Claude Code.